The audit path in an inclusion proof connects one Access Transparency event to a checkpoint's root hash in the transparency log (beta, Compliance API). For each new event on the Activity Feed, rebuild every leaf entry that the leaf-version rules call for, hash each, and fetch the proof. Walk the path upward from each leaf hash at the event's index. Reproducing the root with any one of them verifies the event. When none does, the event you were served is not the one the log committed.